**Decision guide: what to do with each `stop_reason` under structured outputs**

Structured outputs constrain a Claude API response to a JSON schema, through `output_config.format` for the reply or `strict: true` for tool inputs. Read `stop_reason` before parsing anything. The branches below cover requests to Claude Opus 5.6 and Claude Sonnet 5.6.

**`end_turn`: parse.** The last `text` block is the one to read the JSON from. Fetch each value by its key and assume nothing about order.

**`tool_use`: run the tools.** No other stop reason permits running them. When streaming, hold off until `message_stop`, as a stream helper's final message may end in a `tool_use` block with unfinished input. The response may also list fewer calls than Claude made, even though it succeeded.

**`max_tokens`: raise the limit.** The output may be incomplete, so increase `max_tokens`.

**`refusal`: do not count on the schema.** Claude declined for safety reasons, and what came back may not fit the schema.

**`schema_enforcement_failed`: discard, then decide whether to resend.** These two models return this value when the output never matches the schema. It comes as a billed 200 and shows as `succeeded` in a batch, and the SDKs neither retry nor raise an API error, so status checks alone miss it. A resend can work. It seldom does when the input is missing a required value or falls outside what the schema can express. Log those requests or route them to a person, and revise the schema so each reply fits somewhere, with `null` allowed wherever the prompt lets a value be absent.